**Our Bedrock access lives in a different AWS account from the one hosting our Claude apps gateway. Can the gateway reach across accounts?**

Yes. Claude Code 2.1.281 (September 23, 2026) added `assume_role` on Claude apps gateway Bedrock upstreams. With it set, the gateway calls Amazon Bedrock as an IAM role that it assumes through STS, and that role can be in another AWS account if needed. So the role can sit in the account that holds your Bedrock access while the gateway runs in its own account. The same option can also open one session per developer, which is optional. `assume_role` was added for Bedrock upstreams specifically, meaning the gateway's connections to Amazon Bedrock.